**How do I change one tag on a Claude project through the API without wiping the others?**

Use the Update Project Tags endpoint of the Claude Admin API:

```
POST /v1/organizations/apps/projects/{claude_project_id}/tags
```

It merges what you send into the tags the project already has, so you only name the tag keys you want to set or remove. Any key left out of the request keeps its current value. If a project has values for `team` and `region` and you send a change for `team` alone, `region` is untouched.

The Admin API for project tags is in beta for eligible Claude Enterprise organizations, and each request needs the header `anthropic-beta: ce-project-tags-2026-10-09`.